**Q: My cached chat with Claude is mostly easy questions with the occasional hard one. How do I bump effort for the hard turns and not lose my cache?**

Use per-message effort. In the Claude Messages API, this feature sets a new effort level through a `system` message placed in the `messages` array, so the top-level `output_config.effort` stays as it was. That keeps the prompt cache intact, whereas editing the top-level value between requests can invalidate some or all of it.

Only some models support it. Claude Sonnet 5.5 does on supported platforms, with one restriction: under `thinking: {"type": "between_tools"}`, a per-message `output_config.effort` at a different level returns a 400 error. Use adaptive thinking on Claude Sonnet 5.5 to vary effort by turn.